Writing 60,000 tokens to the prompt cache and sending 45,000 more uncached tokens in the same Claude API call produces a prompt of 105,000 tokens. On most current models that total would not change the per-token rate, but Claude Haiku 5.5 prices by prompt length, so this call lands in the higher price set, which begins above 100,000 tokens. Had those 60,000 tokens been cache reads, the sum would be identical, because every kind of input token is included in the length that Claude Haiku 5.5 measures.